**Q: I built an internal assistant on the Claude Agent SDK in Python. Our execs ask the same handful of questions every week, and each of them phrases it differently and pastes in a half-remembered version of my long prompt. Is there a built-in way to tidy this up?**

Custom slash commands fit this case. A slash command is a predefined prompt template that a user triggers with shorthand such as `/budget-impact`, and it expands into the full prompt. You write and vet the complex prompt once, store it as a markdown file in `.claude/commands/`, and users run that version instead of retyping their own. The result is better consistency and standardization across recurring questions. The command is only a shortcut for users, so it does not add capabilities to the agent.